Failure diagnosis in `/claude-api hillclimb`, the workflow that improves a Claude-powered app round by round against a fixed eval, works from transcripts. A transcript is the actual record of what happened in an eval case. After a run, those records are read to learn why cases failed before a code change is chosen. The shortcut to avoid is pattern-matching on summary statistics, where a cause is guessed from aggregate numbers alone.